When the API spec changes, a generated type can move while a hand-written list derived from it stays behind. The anthropic-sdk-typescript repository catches this with a test that compares the two, checks no behavior, and points in its comment or failure message to the hand-written code that needs updating. No such test is needed if the compiler or type checker already checks the list. The goal is for the generator to emit anything that depends on generated output, at which point the test is removed. `CLAUDE.md` calls this stopgap a tripwire test.